For the on-call runbook of a freight-tracking service built on the Claude API, an engineer wants a status table showing what condition the company's own encryption key can be in and how it changes.

Customer-managed encryption keys (CMEK), which are held in your own key management service, have four states:

- **Not attached.**
- **In use:** Claude reads and writes your data.
- **Unavailable:** requests fail.
- **Deleted:** Anthropic can't recover your data.

Attaching moves a key from not attached to in use, and this step is one-way. Disabling the key or removing Anthropic's access moves it from in use to unavailable within 1 hour. Re-enabling it or restoring access returns it to in use. Deleting the key moves it to deleted from either in use or unavailable. The runbook's only return path is therefore unavailable back to in use.